**The smoke eval CI workflow**

A CI (continuous integration) workflow for a smoke eval, the small set of eval cases that tests a Claude prompt on each pull request, does four tasks in this order:

1. Run the eval script and save what it returns as JSON.
2. Score those results against the threshold, the lowest passing score.
3. Comment on the pull request with the results.
4. Fail the check if the score is below the threshold.

GitHub Actions can run it, and so can any other CI system able to run the eval script.